**Handing task documents to a website through Claude's browser**

Suppose an agent must put a slide deck into a site's upload field. Collect the task's files, and only those, in one directory, and name it as the upload directory of a file policy. Python calls that class `BetaLocalFilePolicy`; TypeScript calls it `BetaNodeFilePolicy`. The confinement works only when the browser and the SDK process see the same filesystem. The last piece is the member that does the uploading, which the browser toolset (beta, Python and TypeScript SDKs) leaves off until you enable it and supply a `confirm` callable: `file_upload`.